**Reservation of rights letter in the claude-cookbooks Acme Insurance manual: basically a polite denial?**

It is not a denial. Template ROR-01, in the sample Acme Insurance claims manual in Anthropic's claude-cookbooks repository, ends with the sentence "This letter is not a denial." The letter tells the insured that the insurer has identified a question about whether coverage applies, and it names that question through an [ISSUE] placeholder. Meanwhile the insurer says it will keep investigating and defending as appropriate. It reserves three rights in case coverage is found not to apply: to deny coverage, to withdraw from defense, or to seek reimbursement. Actual denials in this fictional insurer's manual use separate templates, DEN-PART-01 for partial denials and DEN-FULL-01 for full ones.